When customers reach an agent through a founder's product, that product's UI carries the interaction: streaming events, displaying outputs and presenting `always_ask` confirmations, the prompts from the ask-first permission policy. Behind it, the app talks to the Claude Managed Agents API with one session for each user or job, webhooks for completion, and one vault per end user tagged through `metadata.external_user_id`. This arrangement is the customer-facing case in Anthropic's launch-your-agent skill.